A freight company has stopped using its old shipment-tracking service, and Darius, an Owner of the company's Claude organization, wants nobody to reach its tools from Excel, Outlook, or the desktop app. His staff sign in to Claude for Microsoft 365, the add-in for Excel, PowerPoint, Word, and Outlook, through the Enterprise Admin Console.

The tracking service is an MCP server, listed under "Managed MCP servers" on the Connectors page under Desktop 3P. To withhold it from everyone, Darius removes it in the console. Removal takes the server away from both the add-in and Claude Desktop.

Setting the server's "Default state" to "Off" would not do the job, because the add-in doesn't use that setting. A console change usually reaches an online add-in within about 10 minutes. If it doesn't, Darius asks the member to restart the Office app.